**Q: Will Delete project take a classic project's chats down with it?** I expected a cascade.

**A:** There is no cascade for a classic project, the kind that bundles chats. While any chat is still attached, the Compliance API for Claude Enterprise refuses the delete and answers with HTTP 409:

```json
{
  "error": {
    "type": "invalid_request_error",
    "message": "The \"claude_proj_01KGp4eZNug9ri4kE35RSppq\" project cannot be deleted as it has chats attached to it. Delete or detach all chats, and try deleting the project again."
  }
}
```

The error type is `invalid_request_error`, and the message names the project and the remedy. A single remaining chat is enough to trigger it. Delete or detach all of the chats, then send Delete project again.